**Decision guide: which Enterprise Frontier Safeguards choices can be reversed?**

Enterprise Frontier Safeguards (EFS), in beta on Claude Platform on AWS, is configured in the Claude Console in three parts: adding buckets and keys, turning EFS on for a workspace, and checking the result. Some choices along the way are irreversible, so weigh these three before starting.

**Should the organization get access?** You can't undo this yourself. Removing access means contacting your Anthropic account team. Getting access also switches on the Compliance API for the organization. It does not turn EFS on for any workspace.

**Should you attach a customer-managed key?** A customer-managed key is your own encryption key, and it is the only optional item here. Attaching it is permanent. Doing so turns off some features and can permanently turn on Access Transparency, which records access by Anthropic personnel to the data it covers. If you are unsure, review which features change before you attach anything.

**Are you ready for customer-owned storage?** This step is partly reversible. You may change your bucket or stop using it, but stopping takes the workspace off EFS. Like the key, customer-owned storage can permanently turn on Access Transparency. Plan for the bucket to serve one Anthropic organization only.

Storage also carries a staffing consequence. It needs Anthropic Human Review to be off, which means people at your organization must review Safety Cases. Identify those reviewers as part of the plan.